Projects came to third-party (3P) deployments of Claude Desktop in v1.25927.0 (2026-08-04) as a way to organize Chat conversations. A user can create a project, start a chat inside it, or move existing chats into it. The feature does not depend on the Cowork tab: Projects stays available even when an administrator has turned that tab off.